**Isn't an absolute mount_path the literal location in the container?**

*I've mounted plenty of container volumes. If I give a Claude Managed Agents file resource a path that starts with a slash, surely that's exactly where it appears?*

Not for `type: "file"` resources. Their `mount_path` is rooted under `/mnt/session/uploads/`, even though the value is written as an absolute path. This entry:

```ts
{ type: "file", file_id: file.id, mount_path: "/data.csv" }
```

produces `/mnt/session/uploads/data.csv`. The file is not placed at `/data.csv`. That matters most when you write instructions for the agent. A prompt that points at the file should spell out the full location, as in "Summarize `/mnt/session/uploads/data.csv`", and should not repeat the short `mount_path` value you sent at session creation.